**Q: What can I do with user profiles from the Claude TypeScript SDK? I need to make new ones and look up existing ones.**

Both needs are covered by `client.userProfiles`, the namespace for user profiles in the Claude API TypeScript SDK. It is non-beta and hangs directly off the client object. These three methods are available there:

- `client.userProfiles.create(...)` makes a new profile.
- `client.userProfiles.retrieve(id)` fetches one profile by its id.
- `client.userProfiles.list()` lists profiles.

The profile id that these calls return has a further use: pass it as the `user_profile_id` parameter on `client.messages.create`.